**In the "Ship Your First Managed Agent" workshop, does the sample known-noise.md say auth identity-provider timeouts can always be ignored?**

Not always. The sample file in anthropics/cwc-workshops treats the auth service's `upstream identity-provider timeout` as noise when it lasts a minute or two, which happens a few times a week in the fictional stack. In those blips idp.internal falters, the circuit breaker opens and closes, logins come back without intervention, and no page fires. The file says to ignore it "unless it lasts more than five minutes."

Two other kinds of log line are also marked as noise. `GC pause` warnings are called normal on any service when they are under 400ms, and `healthcheck OK` debug lines are described as volume only.